**Prerequisites for Okta SSO setup in Claude**

Okta SSO setup for Claude, which connects single sign-on (SSO) to Okta as the identity provider, has three access prerequisites:

- The right Claude role: Owner or Primary Owner on Team and Enterprise plans, or Admin in a Console organization.
- Administrator access to Okta.
- A domain that has already been verified in Claude's Identity and access settings.

A Console organization also needs a parent organization.